# Design Note: How SendMessage Addresses and Routes Agents in Claude Code

`SendMessage` is the tool Claude uses in Claude Code to resume a subagent. Its `to` field accepts either an agent ID or an agent name. The tool works without agent teams. Only structured team-protocol messages, for instance `plan_approval_response` or `shutdown_request`, need that feature enabled.

## Names can change owners

A name can be reused, as happens when a background agent is re-spawned under the name of an earlier one. `SendMessage` guards against this by checking that a name still points to the agent it reached earlier in the conversation. When a newer agent holds the name, Claude Code refuses the send instead of delivering it to the wrong recipient. The error states which agent the name reaches now, which lets Claude retarget.

The earlier agent is not cut off. While it is still running, Claude can address it by the agent ID that it received at spawn time. The name check covers only the current conversation, and running `/clear` resets it.

## Where results go

Claude in the main conversation is not the only possible sender. Any subagent whose tools include `SendMessage` can resume another agent, and two routing rules apply:

1. In an interactive terminal session, the resumed agent reports to the subagent that resumed it. That subagent holds off finishing its own work until the result arrives.
2. If the recipient is an agent that the sender reports to, such as the sender's own launcher, Claude Code resumes the recipient and leaves the destination of its results unchanged.